Five resolution options are listed for C++ code written against the Zoom Video SDK for Windows. The lowest is `ZoomVideoSDKResolution_90P` and the highest is `ZoomVideoSDKResolution_1080P`, with `ZoomVideoSDKResolution_180P`, `ZoomVideoSDKResolution_360P` and `ZoomVideoSDKResolution_720P` between them. According to the API reference in the partner-built Zoom plugin (anthropics/knowledge-work-plugins), all five belong to one enum, which is named `ZoomVideoSDKResolution`.

```cpp
ZoomVideoSDKResolution resolution = ZoomVideoSDKResolution_720P;
```